Hana is writing onboarding notes for new hires. They have already added her company's Claude Code plugin marketplace, and she needs to give them the exact line that installs the formatting plugin. She isn't sure which names go into it.

Both names come from `marketplace.json`, the marketplace's catalog file. The part before the `@` is the `name` of the plugin's entry. The part after it is the top-level `name` of the catalog. For an entry named `code-formatter` in a catalog named `your-marketplace`, a user runs this in a Claude Code session:

```
/plugin install code-formatter@your-marketplace
```

Hana should open `marketplace.json`, copy the entry's `name` and the top-level `name` exactly as written, and join them with `@` in her notes.